Resource URLs returned by the Zoom MCP server are not open links: they still require the bearer token, which is the access token sent in a request header. A direct download made without it returns `401`. The troubleshooting guide in the partner-built Zoom plugin for Claude says to include this header when fetching such a URL directly:

```
Authorization: Bearer YOUR_TOKEN
```